**Shimmer tokens in Claude Code themes**

`claudeShimmer`, `warningShimmer`, `permissionShimmer`, `promptBorderShimmer`, `inactiveShimmer` and `fastModeShimmer` are paired variants of the Claude Code custom theme tokens `claude`, `warning`, `permission`, `promptBorder`, `inactive` and `fastMode`. Each one supplies the lighter color used in the spinner's animated gradient. If the animation looks mismatched, override the shimmer together with its base token in the theme file under `~/.claude/themes/`:

```json
{
  "base": "dark",
  "overrides": {
    "claude": "#a78bfa",
    "claudeShimmer": "#ddd6fe"
  }
}
```